Sometimes a Claude turn stops unfinished because a tool that runs on the server used up its iteration limit. A manual Go loop handles this by appending the paused response to the history and re-sending, including the container ID if any response has had a container. To keep this bounded, the example loop for the Claude Go SDK counts consecutive resumes, exits with an error once the count passes 5, and clears the count when a response comes back unpaused. The condition it tests is `resp.StopReason == anthropic.StopReasonPauseTurn`.